**Resumable Messages authentication by platform**

Resumable Messages (beta) uses whichever credentials fit the platform that serves the request. On the Claude API, an interactive sign-in with the CLI can supply the access token, and other credentials are available as well. On a cloud platform, such as Amazon Bedrock or Microsoft Foundry, requests use that platform's credentials. Cloud platforms also have their own rules for the feature, and some of them prevent a lost resumption token or a higher cost.